**We're cleaning up a big list in Kit. I assume the Kit MCP has batch operations so Claude isn't tagging people one at a time. Correct?**

Correct. The Kit MCP, which connects Claude to a Kit email marketing account, lists eight bulk tools:

- `bulk_add_subscribers_to_forms`
- `bulk_create_custom_fields`
- `bulk_create_subscribers`
- `bulk_create_tags`
- `bulk_delete_tags`
- `bulk_remove_tags_from_subscribers`
- `bulk_tag_subscribers`
- `bulk_update_subscriber_custom_field_values`

For tagging work, `bulk_tag_subscribers` applies tags and `bulk_remove_tags_from_subscribers` takes them off, while `bulk_create_tags` and `bulk_delete_tags` handle the tags themselves. The other four cover subscribers, forms and custom fields.